`version` on an `anthropic_beta_agent`, the Anthropic Terraform provider's beta resource for a Claude Managed Agents agent, begins at 1. Each apply that changes the agent publishes a new version and increases the number. Sessions choose how to relate to it. Naming just the agent's ID selects the latest version, and naming a version along with the ID keeps the session on that version.